Someone who hands Claude a bigger job on their computer doesn't have to stay at that screen to follow it. Where their organization permits it, they can walk away and later look in on the job, or resume it, on mobile or the web. Cloud execution makes this possible: in unified Claude for Claude Enterprise, where chat and Cowork are one experience, tasks run in the cloud.